**Q: I've been treating Opus as a last resort in Claude Code and saving it for emergencies. Is that how it's meant to be used?**

Not quite. In Claude Code, Opus is the recommended starting point for most coding, including features, debugging, refactors, and architecture calls. It also offers deeper reasoning for harder problems, such as large cross-cutting refactors, difficult debugging, or architectural decisions. Your caution has a real basis, though: Opus uses meaningfully more of your quota, so consider switching to Sonnet for routine work. Exact model versions and availability change over time, so run `/model` to check which ones your account has and to switch between them.